Halfway through a two-city speaking trip, a museum curator named Dae-ho suspects that his second flight has shifted. He booked the trip through AUTONOMAD, a travel plugin in the Claude marketplace, and he has two questions: did anything move, and can he get a different flight without leaving the conversation with Claude?

AUTONOMAD's listing treats these as separate abilities. Once a trip is booked, Claude can tell the traveler what changed on it, and the listing gives a moved flight as its example. Dae-ho can therefore ask Claude about changes on the strength of his booking. Acting on the change is conditional. To have Claude rebook or cancel on request, he needs to add AUTONOMAD's Trip Concierge. With Trip Concierge added, the listing says, he can just ask Claude to rebook or cancel, even mid-trip.